Cloud scheduled tasks in Claude Code suit work with three qualities: it is unattended, it is repeatable, and it is tied to a clear outcome. A task is a saved prompt with repositories and connectors that runs automatically when a Schedule, API, or GitHub trigger fires. Backlog maintenance, alert triage, custom code review, and deploy verification are examples of that kind of work. The feature, formerly routines, is in research preview.